**I'd love to have the Claude orchestration mode example hunt for flaky tests in my project. How do I point it at the repo, some path flag?**

You point it there by where you start it. The Python script's argument is the task, and the agents work in the directory you launch from. For a repository review, change to the repository root and run:

```bash
python orchestration_mode.py "Review this repository for flaky tests and propose fixes."
```

Orchestration mode means the model splits substantive work across parallel subagents by default. Those agents run model-written bash commands directly on your machine without a sandbox, so both the repository directory and the surrounding environment must be ones you are comfortable exposing. Add sandboxing before going beyond local experimentation.